**What breaks if I set `workflows.enabled` to `false` on self-hosted Claude Managed Agents? I assumed it only blocks new workflow runs.**

It affects more than workflow runs. The setting decides whether agents can start dynamic workflow runs, and with `false` they can't. The side effect is that any agent that has workflows can no longer start sessions, so check which of your agents have workflows before you change it.

The default is `true`, and the matching environment variable is `CMA_WORKFLOWS__ENABLED`. The setting belongs in the server's YAML settings file, which is `compose.config.yaml` on Docker Compose or the `server.config` value of the server Helm chart on Kubernetes. Restart the servers after you edit it.